**Browser still open after the run ended**

*My agent answered, the loop finished, and the browser session is still sitting there. I passed `tools=[browser]` and assumed the runner owned it from that point. Bug?*

It's working as designed. You connected the driver correctly: with the browser toolset in Anthropic's SDKs (beta), the driver instance itself is the entry in `tools`, written `tools=[browser]` in Python and `tools: [browser]` in TypeScript. Handing it over doesn't hand over cleanup, though. The tool runner never closes the toolset, so closing it when you're done is your job.

In Python, open the driver with `with ExampleBrowser() as browser:` and do the run inside that block. In TypeScript, call `await browser.close()` in a `finally` block. `ExampleBrowser` is a made-up name here for a real provider's driver class.